The `/help` command in the SearchAtlas Toolkit plugin, listed on the Claude marketplace, serves as the toolkit's command reference. It lists all of the `/searchatlas:*` commands and gives descriptions of which SearchAtlas capabilities each one uses. It is one of the commands included in the plugin, alongside others such as `/my-account` and `/business-report`.